To learn which companies, job titles, seniority levels and industries LinkedIn Ads leads come from, a Claude user can turn to Windsor.ai for Paid Media. Sellers advertising on Amazon Ads can use that marketplace plugin too: its listing names search terms, products, ACoS (advertising cost of sales) and ROAS (return on ad spend) as the Amazon reports.